Before his free half hour starts, a housing clinic supervisor named Tomasz wants to know what he will be asked when he sets up his students' AI tools, so he can pull his notes together. The `/legal-clinic:build-guide` skill, from the legal-clinic plugin in Anthropic's claude-for-legal repository, walks a supervising attorney through six topics in this order:

1. Practice area
2. Intake questions
3. Pedagogy posture
4. Review gates
5. Cross-plugin checks
6. Local rules

Pedagogy posture is the setting for how much the skills do and how much the student does, with three values: assist, guide or teach. Review gates route chosen items to the supervisor, and cross-plugin checks wrap skills from other plugins in a supervision layer. Tomasz can arrange his notes to match, starting with what students should ask a new tenant and ending with local rules.